**Q: I'd like Claude Security to read our shared library without flagging issues in it. Is that possible, and is it free of the repository cap?**

It's possible, but the library still counts toward the cap. A project in Claude Security (beta, Enterprise plans) holds up to eight repositories, and each one is used in one of two ways:

- **In scope:** Claude scans the repository and reports findings in it.
- **Context only:** Claude reads the repository during scans but reports no findings in it.

Your shared library fits the context-only option. Both kinds count toward the eight, so six in-scope repositories plus two context-only ones fill a project. You manage a project's repositories on its Resources tab.